Locking `/v1/skills` against all writes on Claude Platform on AWS involves three IAM denies. New skills (`POST /v1/skills`) are stopped by denying `CreateSkill`, and removal of a skill (`DELETE /v1/skills/{id}`) by denying `DeleteSkill`. Those two leave versions untouched: a principal could still add or remove one, and new versions also get past a wildcard deny on `Create*`. The action to deny for version changes is `UpdateSkill`.